A program director wants every caseworker in her division to have Claude work from the same set of skills. Since the move to Claude Desktop, she has been asking each person to set them up one by one, and the versions keep drifting apart.

Claude for Government has a central route for this. An administrator adds the skills as a plugin in the admin portal, which gives the same skills to everyone in the tenant or to everyone in one organization. For her division, the administrator can target its organization. The admin portal is in the browser, at the agency's Claude for Government address followed by `/gateway`. This matters because a project can't do the job: projects in Claude Desktop are stored on each user's device and aren't shared between people.